The get-started skill, part of the Griffin31 plugin for Claude, is the plugin's entry point. Its description tells Claude to start with it, before replying, whenever the engineer greets Griffin or Griffin31 or starts work on a tenant. Example greetings are "hi", "hello" and "hey Griffin". The skill opens the Griffin31 account and aims to get to fixing fast.